**Will the grading model accept a confident but off-topic reply?**

Imagine that a Claude app returns an assured, well-written answer to a question nobody asked. If a model grades the eval, that reply has to fail. The same goes for a reply with no text at all and for one that says only "I don't know." Feeding the grading model these three responses before the full run, and confirming that it rejects all of them, is how you test an eval's judge.